Two engineers on a museum audio-guide product disagree in code review. One sets up request monitoring once for the Go program, and the other wants it handed explicitly to the object that talks to Claude. Each suspects the other's version won't work.

Both work. An Anthropic Go SDK client can get its OpenTelemetry tracer provider, the object that creates spans, in either of two ways. The first registers the provider through the `otel` package and then builds a plain client:

```go
otel.SetTracerProvider(provider)
client := anthropic.NewClient()
```

The second passes the provider to one particular client as an option:

```go
client := anthropic.NewClient(option.WithTracerProvider(provider))
```

The provider must be in place before the first call that should be traced. Separately, OpenTelemetry for Go has no default propagator, so Claude API spans can join the trace only once `otel.SetTextMapPropagator(propagation.TraceContext{})` has been called.